# Questions from interceptor authors moving the Claude Java SDK to `2026-10-21`

An interceptor is your own code that handles an `HttpRequest` on its way out of the client. These answers cover the Java SDK major version after v2, the first to use Claude API version `2026-10-21`.

**Can my interceptor see which API version a request carries?**

It can now. The client attaches the default `anthropic-version` header first and runs interceptors afterward. In v2 the order was reversed: the backend attached the header once the interceptors had finished.

**I set my own version with `putHeader`. Is that still correct?**

No. The header already has a value when your code runs, so `putHeader` leaves the request with two values. Switch the call to `replaceHeaders`:

```java
request.toBuilder()
    .replaceHeaders("anthropic-version", version)
    .build();
```

**My interceptor test fails before it reaches the interceptor. Why?**

Look at how the test creates its request. A hand-built `HttpRequest` with no base URL makes `build()` throw an `IllegalStateException`. The same test ran on v2 because `build()` handed back a request with a `null` `baseUrl()`.

**What does a valid test request look like?**

Give the builder a base URL along with the method:

```java
HttpRequest request = HttpRequest.builder()
    .method(HttpMethod.GET)
    .baseUrl("https://api.anthropic.com")
    .build();
```

**Do the requests that the SDK creates need the same fix?**

They do not. Every request that the SDK builds already had a base URL, so the new requirement concerns only the ones that your code constructs.